Sometimes a suspected interaction between configuration options cannot be followed all the way through the code, from loading to the decision point where the effect would show. Such a candidate supports no claim and adds to no count, yet it is not discarded: it goes on its own list with a record of the obstacle that stopped the trace. The Claude Security plugin's configuration interaction audit, stage 3 of its attack-surface-analysis pipeline, labels these candidates unproven.